A teammate asks which versions of a Claude Managed Agents agent exist and when each was updated. The answer comes from two properties on each item of the agent's version list, `version` and `updatedAt`. To walk that list in PHP with SDK 1.0.0 or later, give the agent's ID to `$client->beta->agents->versions->list()` and iterate with `pagingEachItem()`.

```php
foreach ($client->beta->agents->versions->list($agent->id)->pagingEachItem() as $version) {
    echo "Version {$version->version}: {$version->updatedAt->format(DateTimeInterface::ATOM)}\n";
}
```